**Q: What does `display: "omitted"` actually buy me on the Claude API?**

An earlier start for streamed answers. Thinking is the reasoning that Claude does before it replies, and `display` is the setting for how much of it you see. When the value is `"omitted"`, the API doesn't send any thinking text ahead of the streamed answer, so the answer can begin arriving sooner. The speed gain applies to streaming. Don't count on a discount, though: the full thinking is billed under `"omitted"` just as it is under every other `display` value, so the response is faster in a stream but no cheaper.